**Team and Enterprise login expiry in Claude Code**

A Team or Enterprise login that expires has had a different effect in Claude Code since version 2.1.340, released on December 8, 2026. That release changed Claude Code to usually stop at that point. Before the change, it continued on a saved Console sign-in. The stop was described as the usual outcome, not as a guarantee for every case.